Retrying is the right reaction to two of the error codes that a structured outputs request to Claude Sonnet 5.6 can receive. Start by upgrading your SDK to its newest version, which is part of bringing structured outputs or strict tool use to this model. Then make the calling code send the request again if the Claude API fails while it compiles your JSON output schema. The codes that it can return during compilation are 429 and 529.